`structuredContent` and `content` can carry the same data in a `CallToolResult`, the result of a `tools/call` tool invocation in Model Context Protocol (MCP) version 2026-07-28. The specification's example does this with weather readings: a text block in `content` holds them as a serialized JSON string, and `structuredContent` holds them as a JSON object.

```json
{
  "resultType": "complete",
  "content": [
    {
      "type": "text",
      "text": "{\"temperature\": 22.5, \"conditions\": \"Partly cloudy\", \"humidity\": 65}"
    }
  ],
  "structuredContent": {
    "temperature": 22.5,
    "conditions": "Partly cloudy",
    "humidity": 65
  }
}
```